**Which Console setting stops Anthropic staff from reviewing flagged traffic? Takes effect when?**

On Claude Platform (the Claude API, configured in the Claude Console), for a workspace on Anthropic-managed storage, look for **Who reviews flagged cases?**. If the Console shows that setting, it controls Anthropic Human Review, under which a small, specialized Anthropic team can review the findings of automated safety monitoring. Selecting **Anthropic** switches Human Review on, and selecting **My organization** switches it off. Either change can take up to 2 hours to apply. Turning it off on Anthropic-managed storage is part of Enterprise Data Controls, the feature set for workspaces that are eligible for Enterprise Frontier Safeguards (EFS, in beta) but keep Anthropic-managed storage.